Five commands in Anthropic's legal-clinic plugin are affected when a law school clinic adds a practice area to its profile. Matching Westlaw search terms get added by `/research-start`; the practice-area prompts get picked up by `/client-letter`, `/memo` and `/draft`; and matters of the new type go through the new template at `/client-intake`. This account of the effects comes from `/legal-clinic:customize`, the skill that makes the edit and describes the consequences to the user before confirming.